An e-commerce developer explicitly approves a supplier's address for Claude's Slack sessions. Afterward, lookups work but `POST` requests to that supplier, which the environment used to let through, are stopped.

This follows from Create Bundle Domain, a Claude Tag endpoint in the beta Organization API that allows or blocks requests in sessions that can use a Bundle (the package attached to Slack channels or workspaces):

```
POST /v1/organizations/claude_tag/bundles/{bundle_id}/domains
```

Allowing a named host covers only `GET`, `HEAD`, and `OPTIONS` by default, and it stops other methods that only the environment allowed. His `POST` calls were in that group.

Two more rules apply to this endpoint. A Bundle attached closer to the channel can override a block. After a timeout or a 5xx error, the request can be sent again, and it returns 409 if the Bundle Domain was stored.